Xcode's autocomplete offers no entry for the Claude model a travel phrasebook developer wants to try, and updating the dependency isn't possible this week. Claude for Foundation Models, the beta Swift package for the OS 27 betas, ships new models as new constants in package releases, but an ID without a constant is still usable. The developer builds a `ClaudeModel` and states what the model accepts:

```swift
let model = ClaudeModel(
  id: "claude-experimental-x",
  capabilities: .init(samplingParams: false, effortLevels: [.low, .high])
)
ClaudeLanguageModel(name: model, auth: auth)
```

In this example the declaration says the model takes no sampling parameters and accepts the `low` and `high` effort levels. The package reads it to decide which fields go into a request. A field the model rejects produces a hard error, which is why there is deliberately no shorthand that guesses capabilities from the ID.